In the output of `/ip-legal:portfolio --report`, the deadline report of the ip-legal plugin in Anthropic's claude-for-legal repository, the two most urgent groups carry different details. An entry under 🔴 LAPSED / IN GRACE shows the action, the original due date, the date the grace period ends and a status of grace or lapsed. An entry under ⏰ DUE WITHIN [N] DAYS shows the action, its due date, the basis for the deadline (for example "5th-6th anniversary of registration") and the agent firm or docket ID if one is present.